**How to get guidance from the Modern Web Guidance plugin**

Modern Web Guidance, a Claude marketplace plugin, gives a coding agent a skill that looks up current web best-practice guides. There are four ways to put it to work.

**1. Let it activate on its own.** The skill starts automatically when the agent works on web UI, layout, scroll/motion features, performance optimization or Web APIs. For these tasks you do not have to call it.

**2. Ask for a feature.** Describe what you want built, for example:

```
Add a popover menu using modern web APIs
```

The skill searches for the latest best-practice guide and retrieves it before any code is written.

**3. Run the command.** To explicitly trigger a search for guidance on a specific web feature or use case, use:

```
/modern-web-guidance
```

**4. Ask about a named feature.** Questions about specific modern features lead the agent to consult the latest standards-based patterns. Examples include View Transitions, Container Queries, Popover API, Anchor Positioning and scroll-driven animations.

The first route depends on the kind of work the agent is doing. The other three are direct invocations, where your request or command names the feature or use case that needs guidance.